For a trade show's exhibitor portal, a developer needs the field list of each booth order PDF saved as JSON, and wants a model for wiring instructions to a Python helper.

Anthropic's PDF form example of an Agent Skill (instruction files for Claude bundled with executable scripts) shows the wiring. The instruction file `pdf/forms.md` tells Claude to run this from its own directory:

```bash
python ./extract_fields.py <input.pdf> <fields.json>
```

The relative path refers to `pdf/extract_fields.py`, shown here with part omitted:

```python
from pypdf import PdfReader

def write_field_info(pdf_path: str, output_path: str):
    """Extract form fields from PDF and store as JSON."""
    reader = PdfReader(pdf_path)
    fields = get_fields(reader)
    with open(output_path, "w") as f:
        json.dump(fields, f)

# ... omitted ...

if __name__ == "__main__":
    if len(sys.argv) != 3:
        print(f"Usage: python {sys.argv[0]} <pdf_path> <output_json_path>")
        sys.exit(1)
    write_field_info(sys.argv[1], sys.argv[2])
```

The script reads the PDF with pypdf's `PdfReader` and writes the form fields as JSON. Given the wrong number of arguments, it prints a usage message and exits with `sys.exit(1)`. Claude can run it without loading its contents into context.